**What are the basic ways to keep Claude API costs down from TypeScript?**

Two strategies cover different needs when you use the `@anthropic-ai/sdk` package. The first is prompt caching, which is meant for context that repeats across requests. You turn on the automatic form by passing `cache_control: { type: "ephemeral" }` to `client.messages.create`, and later requests pay less for the part of the prompt that was cached.

The second is token counting. Calling `client.messages.countTokens(...)` before you send a request returns the number of input tokens, which you multiply by the model's input price to estimate the input cost. Caching reduces what you pay for repeated text, while counting tells you in advance what a request's input is likely to cost.